An operations engineer copies a chat-based analyst's configuration into a job meant to run overnight with nobody watching, and asks whether the shell permission can stay as it is. The README of the assistant-ui quickstart for Claude Managed Agents, in Anthropic's claude-quickstarts repository, advises matching the policy to the surface.

That quickstart sets `bash` to `permission_policy: always_ask`, which makes the session stop before each command and wait for an Allow or Deny. The setting belongs there because a human is at a keyboard to answer it. A scheduled or headless deployment wants `always_allow`, or bash turned off. Left on `always_ask`, the overnight session parks forever waiting for a click that never comes, so the engineer picks one of those two options before scheduling the job.